Five tools, named `get_weekly_trends`, `get_user_profile`, `show_email_preview`, `engage_suggestions` and `ask_ValidityEngage`, make up the tool list of one plugin in the Claude marketplace. That plugin is Validity Engage, which connects Claude to the service of the same name. It pulls data directly from Validity's APIs on a read-only basis and needs an authenticated Validity account, with users signing in through their Litmus login.